A head of IT operations realizes that his incident runbooks, phone lists, and team chat all live on systems an attacker could lock him out of. Anthropic's "Seven security projects for defenders to start now" (December 18, 2026) tells teams to plan for losing the tools they respond with. That means setting up out-of-band communications, break-glass accounts, and offline copies of runbooks and contact lists. The post also advises putting retainers in place with an incident response firm and outside counsel, and knowing the organization's notification deadlines. Two further steps apply if AI is part of the response: confirm that it is approved for incident data, and apply for Defense Access in Anthropic's Cyber Verification Program now, ahead of any incident.